**Fetch and search tools in a Claude forms plugin**

Fetching submissions, fetching insights and searching documentation each give their name to a tool in one Claude marketplace plugin: `fetch_submissions`, `fetch_insights` and `search_documentation`. They are listed alongside form-building tools such as `create_new_form` and `publish_form`. The plugin that includes them is Tally, whose listing says it generates form questions from a plain-English description of what the user needs.